# How to add and run a skill from the TypeScript Claude Agent SDK

A skill is a packaged set of instructions that Claude can use during a Claude Agent SDK session. You create it as a file on disk, and these steps take one from an empty folder to a finished run.

**1. Write the file.** Create `.claude/skills/security-check/SKILL.md`. The block between the two `---` lines is YAML frontmatter, which names and describes the skill. Everything below it is Markdown that tells Claude what to do.

```markdown
---
name: security-check
description: Run a security vulnerability scan
---

Analyze the codebase for security vulnerabilities including:
- SQL injection risks
- XSS vulnerabilities
- Exposed credentials
- Insecure configurations
```

**2. Decide how it gets started.** No registration call is needed, because the skill is available as soon as the file exists. Claude can invoke it when a request fits the `description`. You can also trigger it yourself by sending a slash followed by its name as the prompt.

**3. Dispatch it.** This script uses the direct route through `@anthropic-ai/claude-agent-sdk`:

```typescript
import { query } from "@anthropic-ai/claude-agent-sdk";

for await (const message of query({
  prompt: "/security-check",
  options: { maxTurns: 10 }
})) {
  if (message.type === "result" && message.subtype === "success") {
    console.log(message.result);
  }
}
```

**4. Read the outcome.** When the run goes well, it closes with a result message whose subtype is `success`, and `message.result` holds the skill's output. For this skill, that text is the list of scan findings, such as a SQL injection risk with a suggested fix. The skill shows up in one more place: the init message carries a `slash_commands` array, and `security-check` is listed in it.